**Getting a 400 when adding a service account to an old workspace. Why?**

Check whether that workspace is archived. The Claude API's beta method Add Workspace To Service Account (`POST /v1/organizations/service_accounts/{service_account_id}/workspaces`) answers with HTTP 400 when the workspace named in `workspace_id` has been archived.

Archiving matters on the other side of the membership too. An archived service account can't be added to a workspace, and the endpoint rejects the request. So verify two things: that the workspace ID in the request body points to a workspace that isn't archived, and that the service account ID in the path belongs to an account that isn't archived either.